When a subscriber cancels a real-estate listing writer, the app should end that brokerage's link automatically. The developer copied Anthropic's Python sample and wonders what belongs in the file it reads.

Unlinking through `auth.claude.com` in Claude Platform OAuth linked billing (beta) uses the app's client authentication: a client assertion, which is a JWT for the app's **Expected audience**. The samples read it from the file named by `CLIENT_ASSERTION_FILE`, or take it pasted over `YOUR_CLIENT_ASSERTION_JWT`. Unlinking stops new requests that bill the customer until the app exchanges the code of a new approval.

```python
import os
from pathlib import Path

import httpx2  # comes with the Anthropic SDK

assertion_file = Path(os.environ["CLIENT_ASSERTION_FILE"])

response = httpx2.post(
    "https://auth.claude.com/v1/oauth/revoke",
    json={
        "connection_id": "ocon_01HV9Z",
        "client_id": "clid_01ABcDeFgHiJkLmNoPqRsTuV",
        "client_assertion_type": "urn:ietf:params:oauth:client-assertion-type:jwt-bearer",
        "client_assertion": assertion_file.read_text().strip(),
    },
    timeout=10,
)
```